When a line break should stay within the current block in Claude Docs, the shortcut is Shift+Enter on Windows and Shift+Return on Mac. Two block types have combinations worth telling apart by their modifier keys. A quote uses Shift with the letter B: Ctrl+Shift+B, or Cmd+Shift+B on Mac. A code block uses Alt or Option with the letter C: Ctrl+Alt+C, or Cmd+Option+C on Mac.